**The user-settings entry with values `"adaptive"`, `"extended"`, `"off"` and `"unspecified"`**

Four strings, `"adaptive"`, `"extended"`, `"off"` and `"unspecified"`, along with null, are the possible values of a thinking mode change in Anthropic's Compliance API feed at `GET /v1/compliance/activities`. A parser that expects true or false in `previous_value` and `current_value` would mishandle this entry, and either field can also be absent. The recorded-settings list for `claude_user_settings_updated` omits thinking mode, but older events may carry other settings. Within the `updates` array, the entry is the `ThinkingModeEnabled` object with the type `thinking_mode_enabled`.